`span.model_request_start` and `span.model_request_end` bracket a model inference call in Claude Managed Agents (beta). The first says that the call has started. The second says that it has completed and includes `model_usage`, which holds token counts. Java and PHP name that field `modelUsage`, and C# and Go name it `ModelUsage`. Both belong to the span events, a group of observability markers that wrap activity so that timing and usage can be tracked.